**I'm new to this and figured I could click "Add to Claude" on Euromonitor Passport and start asking about any market without a Euromonitor account. Is that how it works?**

No. The Euromonitor Passport connector for Claude has two listed requirements. The first always applies: you need an active Euromonitor Passport subscription, and it must cover the industries and geographies you intend to query. The second is conditional. If your organization's policies require it, your Claude workspace administrator has to approve enabling the connector. Administrator approval thus depends on how your organization runs its Claude workspace, while the Passport subscription is a requirement for every user of the connector.